**Q: Could someone show me a complete Claude Code config? I'd like people to start on Sonnet 5, see only Sonnet 5.x and Haiku in the picker, and not escape through Default.**

These settings do all three, with `enforceAvailableModels` placed in managed settings:

```json
{
  "model": "claude-sonnet-5",
  "availableModels": ["claude-sonnet-5", "haiku"],
  "enforceAvailableModels": true,
  "env": {
    "ANTHROPIC_DEFAULT_SONNET_MODEL": "claude-sonnet-5"
  }
}
```

`model` starts sessions on Sonnet 5, `availableModels` limits the picker to Sonnet 5.x and Haiku, and `enforceAvailableModels` makes the Default option resolve to a model on the allowlist. The `env` block pins what the `sonnet` alias resolves to. Without `enforceAvailableModels` or the `env` block, a user who selects Default in `/model` gets the runtime default rather than the version you put in `model`.